For brainstorming, planning OKRs, applying a strategic framework, preparing a lesson or organizing a team meeting, a ready-made workflow saves setting things up from scratch. MindMeister, the mind map tool with a plugin for Claude, supplies such workflows under the name template skills, and says they extend to further uses as well.